Task 4, Chart Generation, is one step of the initiating-coverage skill, which belongs to the equity-research vertical plugin in Anthropic's GitHub repository anthropics/financial-services. Its stated purpose is to generate 25-35 professional financial charts for the report. The charts are delivered as image files in PNG or JPG format at a resolution of 300 DPI. Step-by-step instructions for the task are kept in the skill's reference file `task4-chart-generation.md`.